**Q: I thought every Enterprise user got the iOS Simulator pane in Claude Code Desktop. Are there exceptions?**

Yes, there are two cases in which the pane isn't available. One is an Enterprise organization that has a HIPAA configuration enabled. The other is using a third-party provider. Outside those cases, the pane, which shows your app running in Apple's iOS Simulator next to the conversation, is in public beta in Claude Code Desktop on macOS for Pro, Max, Ultra, Team, and Enterprise plans. If neither exception applies to you and the pane still doesn't open, check your Xcode install, your Claude Desktop version (v1.24012.0 or later), and whether your organization disabled the simulator tools by policy.